**Q: I added a pattern to the Auto-join channels table in Claude Tag and assumed Claude would show up in all our existing channels with matching names. Nothing happened. Bug?**

That's expected behavior. Claude Tag's **Auto-join channels** table acts when a public Slack channel is created or renamed: if the name matches one of the patterns at that moment, Claude joins. Channels that already had a matching name aren't picked up, so invite Claude to those as usual.

Private channels still need an invite whatever they're called. Claude also doesn't join a matching channel while the **Enable Claude Tag** switch that covers that channel is off.